# Troubleshooting: a 400 response after changing an advisor request

**Scope:** Claude Messages API requests that include the advisor tool (beta), in which an executor model consults a stronger advisor model. Start from the change you made last.

## You added `tool_choice`

The value `{"type": "tool", "name": "advisor"}` forces a consultation on that request. The field is spelled `toolChoice` in the Java and PHP SDKs and `ToolChoice` in C# and Go. The API answers with `400 invalid_request_error` under either condition:

1. The executor model rejects forced tool use.
2. The request turns on manual extended thinking with `thinking: {type: "enabled"}` rather than using adaptive thinking.

When the call cannot be forced, remove `tool_choice` and ask for the consultation through prompting. Non-Opus executors can get a mid-conversation nudge, a short user message reminding the model that it has not consulted the advisor. Opus executors should not be nudged and need Opus-specific prompting instead. Neither method guarantees a call, so measure how often your executor makes one.

## You toggled `caching` mid-conversation

The `caching` field on the advisor tool definition caches the advisor's transcript between calls. Adding or removing it partway through is an edit to `tools`, and that edit can make the next request return a 400 error. Toggling also produces cache misses.

Choose one value before the first request and keep it, based on the advisor calls you expect in a conversation:

- **Two or fewer:** leave it off, since the cache write costs more than the reads save.
- **Roughly three:** it breaks even.
- **More than three:** the benefit grows, which suits long agent loops.